**Q: Low latency without holding a socket open. Possible with MCP events?**

It is, through webhook delivery. In SEP-3415, the Model Context Protocol (MCP) Events extension proposal created 2026-10-05, the client calls `events/subscribe` to register an `https` callback URL, and the server POSTs signed events to that URL under a TTL that the client refreshes. No held connection is involved. Two requirements come with it. The server must be able to make outbound HTTP requests, and the client, or a proxy acting for the client, must expose a reachable endpoint. A client behind NAT with no public endpoint doesn't meet the second requirement by itself, and poll or push are its alternatives.